The Couchbase plugin is an entry in the Claude plugin marketplace, where its listing calls it the "Official Couchbase plugin (MCP Server + Skills)." It has two kinds of component. One is an MCP server, the Couchbase MCP server, through which the plugin's work is grounded in a real cluster. The other is a set of skills, each covering a particular Couchbase task.